# Docker Compose and Kubernetes compared: `/workspace` volumes during an agent pause

Self-hosted Claude Managed Agents runs on Docker Compose or on Kubernetes. A session can keep files in a `/workspace` volume on both, but the two deployments name the volume differently and treat idle time during a pause differently. A pause interrupts an agent's running sessions and refuses new work until the agent is unpaused.

**What is the volume called?**
Docker Compose builds the name from the project and the session ID: `<project>-ws-<session-id>`. Kubernetes builds it from the sandbox name: `workspace-<sandbox-name>`.

**Which setting controls how long an idle volume stays?**
On Docker Compose it is `CMA_SANDBOX_WORKSPACE_KEEP`, which you set in `.env`. If you leave the default, the idle limit is 7 days. On Kubernetes the relevant setting is `dispatcher.retentionDays`.

**When can Docker Compose delete a volume after a pause?**
At the first check that follows the unpause. Checks happen hourly or at a restart, and a volume that has passed the idle limit can be deleted then.

**Does a pause restart the count on Kubernetes?**
Only when the dispatcher recorded the pause. In that case the days of `dispatcher.retentionDays` begin again from zero. The dispatcher looks every 5 minutes, and it records a pause only while the setting is above `0`. For a pause that it didn't record, the days don't restart.

**Does the release matter?**
On Kubernetes it can. An operator who runs anything other than the latest release should check whether `dispatcher.retentionDays` can delete files while the pause is still in effect.

**Is there a remedy common to both?**
An administrator can reset idle time by sending a no-change update session request to each session that is idle or `paused`, after the agent reaches `paused` and just before unpausing.